To package access for Claude in Slack, an admin (Owner role or Claude Tag Admin permission) first supplies a name, optionally a description, plus a color and an icon, and clicks **Create**. That form comes from clicking **Add** on the **Bundles** tab, found under **Claude's access** in **Organization settings > Claude Tag**. Connectors, repositories, domains, and plugins go in next, each one saved the moment it is added, and any connector placed this way reaches no further than the bundle does. The list that holds them on a Claude Tag bundle's page is **What's in it**.